`DEFAULT_MODEL` in the `Makefile` should be the canonical model setting for Anthropic's archived riv2025-long-horizon-coding-agent-demo repository, according to its LEARNINGS.md, which found model defaults that differed across files and recommends a single source of truth. The document gives two routes. One updates `src/config.py` and `docker-compose.yml` to match the `Makefile` value. The other has `src/config.py` read the setting at runtime:

```python
os.environ.get("DEFAULT_MODEL")
```